**Finding safety evaluations for Claude Opus 5.6**

A team that plans to build on Claude Opus 5.6 (`claude-opus-5-6`, released December 21, 2026) may want to know how Anthropic evaluated the model's safety and what it decided about deploying it. Both subjects, the safety evaluations and the deployment decisions, are documented in one place. Anthropic calls that document the system card, and publishes it on anthropic.com.